**Decision guide: use a Claude weekly reset now or keep it?**

A weekly reset is one type of Claude limit reset. It puts your weekly usage limit back to full right away. You may use it whether or not you have reached a limit, and you can't take it back afterward, so run through these situations first.

**Your regular weekly renewal is a few hours away.** Consider waiting. Weekly limits reset on their usual day and time whether or not you use a limit reset, so the scheduled renewal is about to arrive anyway.

**You are at or near the weekly limit with days to go.** This is the case that a weekly reset fits. The limit is refilled immediately, and your usual reset day stays in place.

**You have canceled or scheduled a downgrade.** Use the reset before the change takes effect. From that point, an unused reset isn't available on the Free plan or the lower plan. Don't count on recovering it by resubscribing: a return to the same or a higher plan before the reset expires comes with no guarantee. If it does show up in Settings > Usage, it is usable.

**You hope to recover money.** A limit reset won't do that. Extra usage that has already been billed isn't refunded, and your usage credit balance stays as it was.